**Self-test: before and after a no-gap change to an MCP tunnel on Docker Compose**

The no-gap method keeps a single-host Claude Enterprise MCP tunnel serving by starting a second Compose project before the first stops.

**1. An install's `docker-compose.yaml` has only `setup`, `mcp-proxy` and `tunnel-client`, but one service sets `container_name`. Does it qualify?**
It doesn't. The file can't have `name`, `networks`, `ports`, `container_name` or a named volume. The change must go out the standard way, with a gap.

**2. The file passes both file rules. What two conditions remain?**
The tunnel has to be below its tunnel client limit, and the MCP servers can't be using the first project's Docker network. All four conditions are required.

**3. What does step 1 involve, and does it cover new images?**
Step 1 is editing the files in `config/`, unless that is already done. New images are set earlier, by starting at "Upgrade to a new release".

**4. With `OLD` naming the first project and `NEW` naming the second, what does this final command do?**

```bash
docker compose -p "${OLD:?}" stop tunnel-client && docker compose -p "${OLD:?}" down &&
  sed -i."${NEW:?}" '/^COMPOSE_PROJECT_NAME=/d' .env && rm ".env.$NEW" &&
  printf '\nCOMPOSE_PROJECT_NAME=%s\n' "$NEW" >> .env && unset OLD NEW
```

It stops and removes the first project, then writes the second project's name to `.env` as `COMPOSE_PROJECT_NAME`.

**5. What should `docker compose ps` show afterward?**
It lists the containers of the new project.